**Redirect URI limits: ten per app, no fragments**

Redirect URIs, the addresses where `auth.claude.com` sends the browser after an authorization request, are capped at 10 for each Claude Platform OAuth (beta) app. None may contain a fragment, which rules out an address like `https://app.example.com/#/callback`. Registration also governs error delivery: `auth.claude.com` sends errors to a `redirect_uri` only when it matches a registered URI, and it doesn't redirect the browser for any other value.